**The `pages` parameter of the Read tool**

`pages` is a parameter of the Read tool in Claude Code that selects a specific page range of a PDF. Claude Code 2.1.30 added it on February 3, 2026. An example value:

```
pages: "1-5"
```

The same release changed `@` mentions of large PDFs. A PDF with more than 10 pages returned a lightweight reference when `@` mentioned, instead of being inlined into context.